To hand inputs to the script that prints a local MCP server's environment variables, Claude Desktop on 3P takes an ordered string list named `envHelperArgs`, set beside `envHelper` in a `stdio` entry of `managedMcpServers`. Left unset, the script gets no arguments, as it also does on versions unaware of the setting, so it should fail if one it needs is absent. Empty arguments, double quotes, percent signs and control characters are not allowed. The app log and other processes can see arguments, so keep secrets out. Users approve bootstrap-delivered values unless machine-scoped device management set that server's address (`trustBootstrapDelivery` overrides this).

```sh
[ -n "$1" ] || exit 1
```